Users of Claude Code may start getting permission prompts for tools that a personal or project skill already pre-approves in its `allowed-tools` field. This happens when the skill's frontmatter also declares `hooks`. A skill without a `hooks` declaration is unaffected, and the pre-approval also survives when the skill runs in a subagent via `context: fork`. The cause is an organization listing `"hooks"` in the managed setting `strictPluginOnlyCustomization`.